"Review interaction history" and "Check the sales playbooks" are two elements of the starting system prompt in the account-intelligence breakout of Anthropic's Agent SDK workshop, and each triggers a lookup on account A-2201. The first makes the agent call the `get_ticket` and `list_open_tickets` tools, where it finds INT-0917, the email announcing the executive sponsor's departure. The second makes it search the knowledge base, where it finds the `kb-churn-signals` playbook.